**Why "don't" lists underperform when shaping agent updates**

A prompt full of prohibitions about an agent's status messages tends to achieve less than one that shows a good message. This holds for the user-facing narration of Claude Opus 5 during agentic work. A developer who wants richer or restyled reporting should describe the updates explicitly and provide samples. One who wants a quieter agent should state how often the model speaks and what form each message takes. Both cases rely on the same method, which is describing the wanted behavior.